After a certificate swap on the system that gives Claude access to a film archive's catalog, the engineer and the claude.ai admin are looking at different screens. Neither can say whether the authority on the server is the same one that appeared in the admin page.

A fingerprint comparison answers this for a Claude Enterprise MCP tunnel. Once the install serves the new certificate, the engineer prints the install's certificate authority (CA) fingerprint. An Owner (Owner or Primary Owner) opens the tunnel from **Organization settings > Tunnels** and compares that value with the CA that setup added under **Certificates**.

A mismatch changes the plan: nothing is revoked, and the engineer replaces the CA that setup created. With a match, the switch continues to the tool call test, which runs after old pods are gone on Helm and added hosts have the new server certificate on Docker Compose.